**Per-message effort: supported models**

Per-message effort is a beta Claude API mechanism for changing effort, the setting for how thorough the model is, partway through a conversation. It takes the form of a system message with empty content and a new level in `output_config`:

```json
{"role": "system", "content": [], "output_config": {"effort": "high"}}
```

All Claude 5.5 models accept it when they run with adaptive thinking, where the model decides how much to think. Two configurations are excluded: Haiku 5.5 with thinking off (`thinking: {"type": "disabled"}`) and Sonnet 5.5 with `thinking: {"type": "between_tools"}`. Requests need the beta `mid-conversation-output-config-2026-07-01`.